**How to Start Using the Dragonboat Plugin in Claude**

The Dragonboat plugin, listed in the Claude marketplace at claude.com/marketplace/plugins/dragonboat, brings Dragonboat's live operating context into agentic PDLC (product development lifecycle) work, covering strategy, insights, investments, products, portfolio, roadmaps, delivery and outcomes.

1. **Confirm the prerequisite.** You need a Dragonboat account, and that account must have MCP (Model Context Protocol) enabled.

2. **Note your access address.** The plugin is reached at the address below, where the placeholder stands for your own account:

```
<your-account>.dragonboat.io/mcp
```

3. **Try a search.** The listing's first example prompt is "Show me all initiatives that are at risk." It says this returns the at-risk items along with their owners and health status.

4. **Try creating intake.** The prompt "Create intake from this meeting note and assign to me." has the notes parsed into structured intake items.

5. **Try an agentic workflow.** With "Find Q2 2026 portfolio items for the Platform team and create a slide deck." the data is filtered and then handed off to generate a presentation.

To see what else can be looked up, check the plugin's nine search tools: `search_capabilities`, `search_customer_requests`, `search_metadata`, `search_objectives`, `search_portfolio_history`, `search_portfolio_items`, `search_solution_requests`, `search_timeframes` and `search_user_views`.